# Decision guide: rerun, or `terraform state rm`?

Terraform state is the record of the resources a configuration manages, and `terraform state rm` drops an entry from that record. With the Anthropic Terraform provider on Claude Managed Agents on Amazon Bedrock (`platform = "bedrock"`), one message tempts people to use the command too early:

```
Cannot tell whether the resource exists
```

A run that reads or deletes a resource stops with this text, and the resource remains in state. Work out which case you are in before touching that entry.

| What you find | What to do |
|---|---|
| Your AWS account doesn't have Claude Managed Agents in the region given as `aws_region` | Check the region value, correct the mismatch, and run the command again. |
| `workspace_id` names an Amazon Bedrock project that doesn't exist | Check the ID, correct it, and run the command again. |
| The resource really is gone | `terraform state rm` is appropriate, and only in this case. |

The first two rows produce identical wording, so inspect both arguments every time:

```hcl
provider "anthropic" {
  platform       = "bedrock"
  aws_region     = "us-east-1"            # check this
  aws_account_id = "123456789012"
  workspace_id   = "proj_01AbCdEf23GhIj"  # and this
}
```

Two limits of the provider explain the second row. It never confirms that the named project exists, so a wrong ID isn't caught by an existence check. It also doesn't create Amazon Bedrock projects, or IAM roles, so a missing project won't appear as a result of running Terraform again.